**I figured adding a folder with `/add-dir` gives Claude free rein to edit it. Is that right?**

No. In Claude Code, an additional directory gets the same permission treatment as the directory you started in, nothing looser. Reading becomes prompt-free: Claude can open files there without asking, with the one exception of the network path check, which still applies. Editing is a separate matter, governed by whichever permission mode the session is currently in. In Manual mode, for example, file modifications generally need your approval, and that holds for the added folder just as it does for the original one. The rule is the same whether you used `/add-dir`, `--add-dir`, or the `additionalDirectories` setting.